**Q: Can I send Claude requests straight to Frankfurt on Bedrock without setting up an inference profile?**

Frankfurt (`eu-central-1`) isn't marked for that; it lists the Global and EU endpoint types only. For Claude in Amazon Bedrock, direct single-region routing without an inference profile is supported in the regions marked "In-region only". An inference profile is the mechanism that routes across several regions in one geography. Seven regions have the mark:

- `ap-northeast-1` (Tokyo)
- `ap-southeast-4` (Melbourne)
- `eu-north-1` (Stockholm)
- `eu-west-1` (Ireland)
- `us-east-1` (N. Virginia)
- `us-east-2` (Ohio)
- `us-west-2` (Oregon)

In Europe, that leaves Stockholm and Ireland. Regional endpoints, which resolve to one region, cost 10 percent more than global endpoints.